**curl command for fetching a Managed Agents thread?**

*Need a one-off shell command to pull a session thread directly from the Claude API. What's the exact call?*

Use the beta Get Session Thread endpoint on `api.anthropic.com`:

```bash
curl https://api.anthropic.com/v1/sessions/$SESSION_ID/threads/$THREAD_ID \
    -H 'anthropic-version: 2026-10-21' \
    -H 'anthropic-beta: managed-agents-2026-04-01' \
    -H "Authorization: Bearer $ANTHROPIC_API_KEY"
```

Set three shell variables first: `SESSION_ID` for the Managed Agents session, `THREAD_ID` for the thread inside it, and `ANTHROPIC_API_KEY` for your key. The key travels as a bearer token in the `Authorization` header. That line uses double quotes so the shell expands the variable, while the two fixed headers use single quotes. A successful request returns status 200 with the thread as JSON.